Four hosting options sit on the shortlist for a wind-farm planning tool. It has two fixed requirements: it runs on a Claude Mythos model, and an operator can add siting rules during a long session without losing the prompt cache.

The second requirement is met by mid-conversation system messages, which insert a system instruction later in the conversation and leave the cached prefix intact. Combining it with the first requirement removes two candidates. Claude Platform on AWS lists no Mythos model for the feature, whether for the Messages API or Managed Agents, and Microsoft Foundry (hosted on Azure) lists none either.

The other two candidates remain. Microsoft Foundry (hosted on Anthropic) lists Claude Mythos 5.2, 5.1 and 5 through the Messages API. Amazon Bedrock (bedrock-runtime) lists Claude Mythos 5.2 and 5.1, through InvokeModel only and not Converse.